**Can I run my own script whenever Claude Code creates a task?**

A hook event exists for that moment. Claude Code 2.1.84, released March 26, 2026, added the `TaskCreated` hook, which fires when a task is created via `TaskCreate`. The two names are easy to mix up: `TaskCreate` is what creates the task, and `TaskCreated` is the hook event that fires as a result.

Attach your script to the `TaskCreated` event to react to new tasks. A later release, Claude Code 2.1.89 (April 1, 2026), documented the `TaskCreated` hook event and its blocking behavior. The hook needs 2.1.84 or later, and `claude --version` shows your installed version.